**Giving Claude enough detail to correct a plan**

If Claude's plan for a PDF form refers to `signature_date` but the form's field is called `signature_date_signed`, the most helpful feedback names the bad field and shows the real ones:

```
Field 'signature_date' not found. Available fields: customer_name, order_total, signature_date_signed
```

Output at this level of detail points Claude toward the repair. For that reason, authors of Agent Skills (instructions and scripts bundled for Claude) are advised to write verbose validation scripts whose error messages are specific.